At a property management firm, Kwame has become the person who knows how to work with Claude. He reviewed the team's practices alone one evening and saved his conclusions in a private notes file. His coworkers never saw them, and neither did Claude.

The habit-review lesson in the Claude Academy course "Introduction to Claude Tag" points to a different approach. Its key takeaway is that habits for working with Claude belong to the team, not to one person. Two actions follow. The team checks its habits together, using the lesson's checklist for one channel. Then it writes the outcome down where Claude can read it. Kwame gathers the people who use the maintenance-requests channel, answers the rows with them, and moves the conclusions out of his private file to a place Claude can read.